**Deep into a long coding-agent run, how should input tokens divide between cache reads, cache writes and uncached input?**

Production data from the Claude API gives a reference. In a six-hour sample, coding requests with 25 or more prior tool calls read about 92% of their input from the prompt cache, wrote 7%, and sent under 1% uncached.

A wider view comes from first-party usage over the 14 days ending August 23, 2026. Counting organization-days (one organization's agent-loop traffic on one day, with caching in use), about 72% of those labeled as coding read 80% or more of their input tokens from the cache. A coding agent under 80% falls in the minority of that group.